`isn't connected yet` appears in output from `claude mcp add --web`, the Claude Code command that adds a remote MCP server to your claude.ai account as a connector. The command continues unless the message starts with `Stopped waiting`. Finish on claude.ai using the account and organization that Claude Code is signed in to. A second message, `Claude Code can't tell yet whether`, also lets the command continue; press Enter when you have finished on claude.ai.